**If I shut my laptop halfway through a Claude Cowork task, do I lose the work?**

No. Claude Cowork runs tasks in the cloud, on Anthropic's servers inside an isolated environment, so closing the lid doesn't stop Claude. Your sessions and files are saved to your Claude account, and you can open the same session from any surface, such as the web, Claude Desktop, or the mobile app. One caveat applies: when a task needs something on your computer, like a local file or your browser, Claude reaches it through the Claude Desktop app on that machine, so keep the app open for those tasks.